Before approving more hardware, a finance-minded CTO asks Lena how full the existing session hosts usually are. Lena's runners come and go quickly, and she doubts that any metric survives long enough to answer.

Two gauges do. In Claude Code self-hosted environments, in public beta on Team and Enterprise plans, runners execute cloud sessions on the company's own machines and export Prometheus metrics. For utilization, Lena compares active sessions with capacity:

```text
sum(claude_code_self_hosted_runner_active_sessions)
sum(claude_code_self_hosted_runner_capacity)
```

Both are gauges, and they are valid at every scrape however long a runner lives. That sets them apart from the end-of-session counters such as `sessions_completed_total`, which scrapes rarely catch on a one-shot environment (`--capacity 1` with the default `--drain-grace-sec 0`). Plotting the two sums on one panel shows the CTO how closely usage approaches capacity.